# Briefing: What Task 2 Hands to the Rest of the Initiating-Coverage Workflow

**Subject.** The financial model that Claude builds in Task 2 of the initiating-coverage skill, found in the equity-research plugin of Anthropic's anthropics/financial-services repository.

**The deliverable.** Task 2 produces one Excel workbook, named `[Company]_Financial_Model_[Date].xlsx`. The example given for the convention is `Tesla_Financial_Model_2024-10-27.xlsx`. A complete workbook holds 6 essential tabs (Revenue Model, Income Statement, Cash Flow Statement, Balance Sheet, Scenarios, DCF Inputs), a cash flow statement and balance sheet with all their line items, and finished Bull, Base and Bear scenarios.

**Who uses it next.** Three later tasks draw on the model:

- Task 3 (Valuation) takes the discounted cash flow (DCF) inputs and the projected financials.
- Task 4 (Charts) takes data for revenue trends, margin charts and scenario comparisons.
- Task 5 (Report Assembly) takes financial data for the report's tables and analysis.

**What counts as success.** The skill's success criteria say the model should be fully dynamic, so that changing an assumption updates the model. It should balance properly, in both the balance sheet and the cash flows, and it should be auditable and easy to follow. It should also support valuation analysis with proper free cash flow (FCF) calculations, a criterion that points ahead to Task 3.

**Status of the output.** The repository's README states that nothing in it constitutes investment, legal, tax or accounting advice, and that its agents draft analyst work product, models included, for review by a qualified professional.